# Briefing: The Road Trip Planner Example Has Moved to claude-quickstarts

**What happened.** The road trip planner, an example built on Claude Managed Agents, has left the GitHub repository anthropics/claude-cookbooks, where it sat under `managed_agents/roadtrip_planner`. Its home is now anthropics/claude-quickstarts, at `managed-agents/roadtrip-planner`. Claude Managed Agents is Anthropic's hosted runtime for stateful, tool-using agents: a developer defines an agent and a sandboxed environment once, then runs them in sessions that persist files, tool state and conversation across turns.

**Why it moved.** The reason is the example's format. The road trip planner is a runnable app rather than a notebook, and runnable apps belong in claude-quickstarts. The claude-cookbooks repository keeps the notebook demos.

**What stayed the same.** The app in claude-quickstarts demonstrates the same four features as the old cookbook version.

**What changed.** Three things differ for anyone who set up the old version:

1. The way the app is set up and torn down.
2. The configuration file that the app reads, and the names of its resource IDs.
3. The name of the directory.

**Where the old code is.** The last version of the road trip planner that lived in claude-cookbooks is at commit `a97b9a2`, under `managed_agents/roadtrip_planner`. This address points to it:

```
https://github.com/anthropics/claude-cookbooks/tree/a97b9a2dc300635f0c26b5e05d0b54bbe0279ee5/managed_agents/roadtrip_planner
```

The current version is here:

```
https://github.com/anthropics/claude-quickstarts/tree/main/managed-agents/roadtrip-planner
```